**Q: My understanding is that Anthropic lets any CA upload to a Claude Enterprise MCP tunnel and problems only surface later. So I can at least trial a publicly trusted root, yes?**

No. Anthropic refuses a publicly trusted root, so it can't act as the certificate authority (CA) for an MCP tunnel in Claude Enterprise.

The behavior you have in mind belongs to a different case. An intermediate CA does upload without an error, although it also misses the type requirement, and each request then fails when the tunnel has no other CA. Both kinds fall short of the same rule: the CA must be a private, self-signed root. Use one dedicated to the tunnel, even for a trial.